**Legacy artifacts and live artifacts in Claude**

Legacy artifacts are Claude artifacts made in a chat that don't use the standard "Share" button. They show "Publish" or "Share & copy link" in its place. Live artifacts are a different category: they are Cowork artifacts made before August 19, 2026, and they follow sharing rules of their own. The usual steps that start with clicking "Share" don't describe how a legacy artifact is shared.